The figure 100,000 became the allowance for unprompted messages between a user's own Claude Code sessions on November 12, 2026. Earlier versions allowed roughly 20 messages from each session to the others on the same machine without a user prompt, and a Claude Desktop Code tab session stopped at 20 messages and waited for the user to type. Both ceilings were lifted to the same new value in the Claude Code 2.1.323 release.